# Pre-launch checklist: request shape and paging loop

Work through these items before scheduling a reader of Security posture activities on the Claude Compliance API Activity Feed.

**The request matches a known-good call.** Compare yours with this cURL version:

```bash
curl --fail-with-body -sS -G \
  "https://api.anthropic.com/v1/compliance/activities" \
  -H "x-api-key: $ANTHROPIC_COMPLIANCE_ACCESS_KEY" \
  -H "anthropic-version: 2026-10-21" \
  --data-urlencode "activity_types[]=org_security_control_attestation_updated" \
  --data-urlencode "created_at.gte=2026-10-20T00:00:00Z" \
  --data-urlencode "order=asc" \
  --data-urlencode "limit=5000"
```

- [ ] The `x-api-key` header carries the Compliance Access Key.
- [ ] `activity_types[]` is `org_security_control_attestation_updated`, so only Security posture activities come back.
- [ ] `created_at.gte` is understood as the earliest `created_at` to read.
- [ ] `order=asc` is present, which lists the oldest activities first.

**The parser handles an activity.**

- [ ] It treats every element of `data` as a separate activity.
- [ ] It reads `id`, `type`, `created_at`, `organization_id`, `organization_uuid`, `actor`, `control`, `action` and `status`.

**The scheduled loop follows this logic.** The fixed date above gives way to the current time minus 4 hours, while the type filter, `order=asc` and `limit=5000` remain in `query`.

```text
cursor = null
loop:
  if cursor is null:
    page = GET /v1/compliance/activities?{query}
  else:
    page = GET /v1/compliance/activities?{query}&after_id={cursor}
  for activity in page.data:
    if activity.id is not in stored_ids:
      store(activity)
      add activity.id to stored_ids
  if not page.has_more: break
  cursor = page.last_id
```

- [ ] An activity is stored only when its `id` is missing from `stored_ids`.
- [ ] The loop exits once `has_more` is false.
- [ ] Otherwise `last_id` from one page becomes `after_id` for the next.
- [ ] The schedule is as frequent as your alerts need; every 5 minutes is one example.